A junior product manager at a fitness-tracking company inherits a spreadsheet with columns for one day, one week, one month and three months after signup. Nobody has explained what each column is supposed to tell her.

The metrics-review skill from Anthropic's product-management plugin, in the knowledge-work-plugins repository, explains it. Retention is the percentage of users who started in period X and are still active in period Y. Each common timeframe answers its own question. D1, the next day, asks whether the first experience was good enough to come back. D7, one week, asks whether the user established a habit. D30, one month, asks whether the user is retained long-term. D90, three months, asks whether this is a durable user. A weak first column points her to the first experience; a weak second column points to habit formation.